The Binder Gauntlet back-tests page, in Anthropic's life-sciences repository, states that no validated computational developability rule set exists for de novo miniproteins. Antibody rule sets such as the Therapeutic Antibody Profiler and clinical-stage assay panels are calibrated on IgGs and do not transfer to 6–13 kDa helical bundles. The page therefore supplies a public reference panel of small proteins with their computed descriptor ranges instead of a threshold. Part B of the `binder-gauntlet` skill (its Principle 4) computes the same descriptors for a user's designs and reports them beside the panel. Nothing in the panel is a pass line.